Automatic drafting of inbox replies and an overnight sweep of accounts for warm signals (hiring intent and funding news are examples) are two business development workflows that can be watched as they are built live. The same session explains the setup step, in which Claude Cowork is given the connectors and skills those kinds of workflows need. Both parts belong to Anthropic's webinar "Claude for Business Development Representatives".